**Step 4 must finish before step 5**

Step 5 of the self-hosted Claude Managed Agents move to Agent Sandbox `v1beta1` on GKE patches the `storedVersions` status of the custom resource definitions. It depends on step 4, which stores every object as `v1beta1`. Finish step 4 first, because Kubernetes doesn't check that you did. After `v1alpha1` is gone, you can't read or delete an object that you missed.